**Q:** Our alerting needs to separate "Claude API said no" from "we never reached it." How would I code that split with the Anthropic Go SDK?

**A:** Check the error's type. `*anthropic.Error` is what you get when the API responded with a non-success status code. Errors that don't come from the API have other types. When the SDK can't connect, for example, `errors.As` can find a `*url.Error`, and that error might wrap a `*net.OpError`. Since the wrapping isn't guaranteed and a connection failure is only one example, keep a default branch.

```go
var apierr *anthropic.Error
var urlErr *url.Error
switch {
case errors.As(err, &apierr):
	// the API returned an error status
case errors.As(err, &urlErr):
	// for example, the SDK couldn't connect; might wrap a *net.OpError
default:
	// some other error
}
```